A head of litigation evaluating AI tools asks whether a generated outline would let a less experienced lawyer read questions from the page and get through a difficult witness.

The `/deposition-prep` skill, in the litigation-legal plugin of Anthropic's claude-for-legal repository, builds an outline from the witness's documents and the case theory. It also states three things that it does not do:

- **Take the deposition.** In the skill's words, "The outline is a map; the attorney drives."
- **Predict what the witness will say.** It prepares for likely answers, "but witnesses surprise."
- **Decide what to ask on the fly.** Follow-ups are the attorney's judgment in the room.

The lawyer therefore arrives with background questions, good-fact and bad-fact topics, impeachment material and a sequence for the fact the case turns on, and still has to conduct the questioning and handle unexpected answers personally.